To compare two versions of a prompt, the team behind an e-scooter rental chatbot wants to replay a month of logged request bodies overnight at a lower price. The logs come from the live chat, where replies appear on the rider's phone as they are written.

Claude Platform's Message Batches API fits the replay, because it processes Messages API requests asynchronously at 50% of standard prices. The logged bodies need cleaning first. Streaming is not available in a batch, and a batch request can't set `stream`. Three more settings are off limits in a batch request:

- the `speed` parameter
- the `fallbacks` parameter
- the value `max_tokens: 0`

The TypeScript replay script should drop `stream`, `speed` and `fallbacks` from each logged body and leave out or change any entry whose `max_tokens` is 0. What remains goes into a request's `params` for `client.messages.batches.create({ requests })`.